The hardest tenth of your tasks is the slice to use when comparing Claude models on Claude Platform, rather than the median or typical task. This slice, called the tail, draws a large share of spend even when nothing fails. Anthropic ranked the 20 problems of one WideSearch benchmark run by cost and found that the two most expensive carried 43% of the spend, while the cheapest half of the problems carried 10%.